Decision Guide: Which Vouch Component Fits the Job?

Vouch is a Claude marketplace plugin that divides its work among named components. The situations below map to four of them.

*You have changed a Claude Code artifact and want the change gated.* Choose vouch-promote, which applies a tournament gate to any change to such an artifact. Its candidates may be prompts, SKILL.md files, subagent definitions, MCP/settings configs, hooks, agent flows or full pipeline.md files (pipeline.md being the file that describes a vouch pipeline's stages).

*You hold a JSON file of claims and need no pipeline run.* Choose vouch-verify. It works standalone, without /vouch-run, sending the list of Claims through the vouch adversary, the plugin's claim verifier, and writing verified verdicts with survival scores attached.

*You have a document and a markdown checklist it should satisfy.* Choose vouch-witness. It evaluates the target document against the checklist and reports per-section pass/fail results, a score weighted by severity, and follow-up questions drawn from the markdown.

*A run stopped partway, for example in a crash, or you have just topped up the budget.* Choose vouch-resume. It picks up a failed or interrupted vouch run by re-running only the phases marked failed or skipped, while completed phases stay as they are.